**Do I have to be at my terminal to deal with every Claude Code permission prompt?**

*I step away a lot, and it would be lovely if the prompts went somewhere else, or if something could vet them for me.*

They can be sent elsewhere with a hook, which is logic that Claude Code runs deterministically at a point in the agent lifecycle. The event you want is `PermissionRequest`. A hook on it can route permission prompts to Slack, to WhatsApp, or to Opus for review.

The Opus route is a pattern suggested by the Claude Code team: the hook passes each request to Opus so that it can scan for attacks and auto-approve the safe ones. Ask Claude to add the hook to get started.